**Q: A teammate moved a folder holding a dozen Claude artifacts and two subfolders. The Compliance API shows no moves for any of the contents. Is my pagination dropping records?**

Those records don't exist, so paging isn't the reason they're missing. `GET /v1/compliance/activities` logs the move of the folder itself as a `claude_artifact_folder_moved` activity, with the folder's "cfld_..." tagged ID in `claude_artifact_folder_id`. The artifacts and folders inside it move along with it and are not recorded as moves of their own.

This activity covers a folder moved into another folder, out of one, or between folders. It is recorded whether the owner or someone else made the move, and whether or not a folder is shared. If you track artifact locations, apply a folder's move to everything it contains.